The checklist that `/demand-draft` writes in Anthropic's litigation-legal plugin begins with pre-send items for a demand letter. The signer does a final read-through. All `[VERIFY]` flags, which mark unconfirmed facts, are resolved. All `[CITE]` placeholders are filled and run through a citator. Privilege markings follow house style. Settlement-communication markers are present or absent as the intake specified, with substance aligned to that posture. Internal copies are cleared, an insurance tender is sent if house practice requires one, and conflicts are confirmed if not yet cleared.